It seemed logical to leave the field blank. A developer evaluating a Claude app that rewrites job postings compares each new prompt with a saved baseline, and since the baseline has nothing to beat, she recorded no win value for its rows. Now the eval report is broken.

In a pairwise eval, a judge picks the better of two outputs, and the comparative metric, here `win`, is the primary metric. A primary metric that is missing on the reference variant breaks the report, so the baseline rows need a value as well.

The value to write is the metric's neutral one. For a win rate, each baseline row gets:

```
win = 0.5
```

Rows for the newer prompts continue to carry the judge's verdicts against the baseline, and the reference variant now has its primary metric filled in on every case.